A coding agent has worked for hours, and its conversation is summarized on reaching a token threshold. A summary point arrives while a long integration test is still executing, and the developer needs to know how to build the next request.

The agent runs on a message thread, a Messages API beta (header `message-threads-2026-08-12`) that stores the conversation on the server. It also sends the `compact_20260112` edit for compaction at a token threshold, in the one form allowed on a thread. The test is an async tool call, still running at the `compaction` block.

In this case, leave the thread:

1. Send the full conversation without `thread`.
2. Still include the `compact_20260112` edit.
3. Keep the messages that came before the `compaction` block.
4. Pass the block back after those messages.

Stay without `thread` until a later `compaction` block has a summary and no call running at it.